The toggle went on without trouble at a drone mapping company running on Claude Platform on AWS, yet the developer's narrowly scoped role was set up only for that switch, and the next task is pulling the list of Anthropic staff views. Enabling the Compliance API and reading from it are separate IAM actions. `UpdateComplianceSettings` covers the **Compliance API** toggle, while `ListComplianceActivities` covers reading the Activity Feed, where Access Transparency delivers each human view of covered content as an `anthropic_access` activity. The developer's IAM policy has to allow `ListComplianceActivities` before the feed can be read. There are two ways to get there: add that action to the existing policy, or use the `AnthropicFullAccess` policy, which grants both `ListComplianceActivities` and `UpdateComplianceSettings`.